Before a podcast editor trims real audio files, its developer wants to know when a function call from `claude-opus-5-6` can be trusted to have the right shape and to name a function that exists.

Strict tool use on the Claude API, enabled with `"strict": true` on a tool definition, ties its guarantees to the response's stop reason. When the stop reason is `tool_use`, two things hold:

* The `input` field of the `tool_use` block strictly follows the tool's `input_schema`.
* The tool `name` is always valid, coming from the provided tools or server tools.

The editor therefore reads the stop reason first. On models later than Claude 5.5, a call that doesn't match can leave the response with fewer tool calls than expected, with no error. In rare cases the response stops with `schema_enforcement_failed`; the editor discards it and doesn't run its calls.